Out of habit, an infrastructure engineer at a drilling-report summarizer is about to create a client's bucket in the Region nearest her office. Her company serves Claude to mining firms on Amazon Bedrock, and this bucket will hold one firm's retained prompts and responses.

That storage belongs to Enterprise Frontier Safeguards (EFS). Whichever party holds the S3 bucket and KMS key creates them, following AWS's instructions with these EFS settings:

* **Region:** the one where the end customer's Bedrock project will be created, whatever her habit says.
* **Policies:** `aws:SourceAccount` in both the bucket policy and the key policy is the platform's AWS account ID, not the end customer's.
* **Notifications:** S3 event notifications on `review-cases/` and `review-notices/`, so that no Safety Case goes unnoticed. The holder of the bucket and key reviews Safety Cases.

Since her company holds this bucket, it also goes in the AWS account that makes the requests.